A founder whose startup sells diagnostic equipment is estimating the size of his market. Before adding a pricing connection to Claude, he wants to know whether it has anything for devices and lab work, or only for general medical care.

The Turquoise plugin for Claude, which connects to Turquoise Health's proprietary healthcare pricing data, provides six tools:

```
explore_knowledge_graph
analyze_medical_rates
analyze_drug_rates
analyze_professional_rates
analyze_lab_rates
analyze_devices_rates
```

Two of them answer his question by name: analyze_devices_rates and analyze_lab_rates. The other rate tools are named for medical, drug and professional rates, which makes five rate tools in all, and explore_knowledge_graph completes the set. Sizing markets is one of the uses that the plugin's Claude Marketplace listing names, and that same listing has the "Add to Claude" button he uses to connect it.